A travel community app launched in English and now receives posts in Portuguese, Korean and Turkish. Its developer runs each foreign post through a translation step before the English-only filter sees it, and the alternative under discussion is training one classifier per language.

Claude's multilingual capabilities make both workarounds unnecessary for content moderation. Traditional machine learning approaches typically require a separate model or an extensive translation process for every supported language. Human moderation requires hiring a workforce fluent in each one. Claude can classify content in various languages with no separate models and no extensive translation processes, which streamlines moderation for a global customer base.

Preparation follows the usual path for moderation with Claude. The developer creates examples of posts that should and should not be flagged, including challenging ones, and reviews them to produce a well-defined list of moderation categories for the prompt.